Files for Claude Science animations and interactive visualizations in Claude, meaning interactive charts, networks, 3D views, and maps, include the data they show. For that reason users should check these files before sharing them. The advice covers both ways of sharing from Claude: sharing the chat and sharing a single result from it.